**Command path can’t be followed**

**Command path can’t be followed** is a blocking finding from Claude plugin directory validation that concerns the command of a hook or an MCP server. It is raised for a variable other than `${CLAUDE_PLUGIN_ROOT}`, a command substitution, a wildcard, or an inline program such as `python3 -c`. Each path should be written in full from `${CLAUDE_PLUGIN_ROOT}`, which Claude Code sets to the plugin's installation directory:

```bash
node ${CLAUDE_PLUGIN_ROOT}/server.js
```